Two contexts are in play when a Go function opens an OpenTelemetry span around a Claude API call: the one given to `Start` and the one that comes back. The Anthropic Go SDK call should receive the one that comes back, so that the SDK span nests under the application's span. Ending that application span is the function's own job, done with a deferred `span.End()`. Both values come from `otel.Tracer("my-service").Start`.

```go
ctx, span := otel.Tracer("my-service").Start(ctx, "summarize_issues")
defer span.End()
// ... pass this ctx to the SDK call ...
```